A backend developer named Tomás has inherited a service and wants to see every version of a list that it could be using, with the most recent one easy to spot.

He calls List Eligibility Lists, an endpoint in the Claude API's beta User Profiles area:

```
GET /v1/user_profiles/eligibility_lists
```

An eligibility list exists in versions, and this endpoint lists them. The `policy` parameter names which eligibility list is meant, so Tomás sends `policy` to pick the list he cares about. The versions come back newest first, which puts the most recent one at the top of the results and older ones after it. The call works only for platforms that Anthropic has approved for this, a condition that Tomás's platform has to meet before he can use it.